Claude goes silent in a Slack channel once that channel's scope is removed, if the organization keeps Claude Tag (Anthropic's Claude app for Slack) off by default on the **Slack** page. With its own setting gone, the channel falls back to the inherited off state. Restoring Claude there takes two steps on the **Channels** tab under **Claude's access**: setting the channel up again, then switching on **Enable Claude Tag in this channel**.